A car-repair estimate app measures how long each streamed reply takes. Its timer stops whenever a block of content ends, so replies with several blocks record too short a time.

The Claude Messages API stream marks the whole reply with two events that each fire exactly once. `message_start` fires at the beginning and contains message metadata. `message_stop` fires at the end and marks the message complete. The `content_block_stop` event only means that one block finished. In the TypeScript SDK:

```typescript
const stream = client.messages.stream({
  model: "claude-opus-5-6",
  max_tokens: 64000,
  messages: [{ role: "user", content: "Explain this brake repair estimate" }],
});

let began = 0;
for await (const event of stream) {
  if (event.type === "message_start") began = Date.now();
  if (event.type === "message_stop") console.log(`${Date.now() - began} ms`);
}
```

The `stop_reason` and final usage come in a different event, `message_delta`.